**Fallback list: the middleware's core option**

The fallback list is the ordered set of entries that a developer hands to the client-side refusal fallback middleware, a beta feature of the Claude SDKs. All seven SDKs that include the middleware accept it, and it has no default, so the developer supplies every entry. Once a beta-namespace Create a Message response has `stop_reason: "refusal"`, the middleware works through the entries from first to last. The refusal's category makes no difference. Non-streaming refusals are always retried, while some streamed refusals that lack a credit token are returned to the caller instead.